Before each analysis, a bioinformatics researcher named Ingrid pastes a long utility program into Claude Code so Claude can check her sample files. The program's text fills space in the conversation, although she only cares about the few lines it prints.

Putting the program into an Agent Skill solves this. A skill is a directory with a SKILL.md instruction file, and the agent skills open standard suggests a `scripts/` subdirectory for executable code. Scripts in a skill directory can run without their contents being loaded into Claude's context. The script executes, and only its output consumes tokens.

The wording in SKILL.md is what matters: it should tell Claude to run the script, not read it. Ingrid adds a line such as "Run the sample-checking script in `scripts/` and use its output. Do not read the script."